**Writing a generic Managed Agents webhook handler in Python: parse, fetch the resource, save it. Any event types where that breaks?**

It breaks for all seven deletion types: `session.deleted`, `vault.deleted`, `vault_credential.deleted`, `agent.deleted`, `deployment.deleted`, `environment.deleted` and `memory_store.deleted`. Fetching is the normal step because payloads contain only the type and IDs, but after a deletion no object remains. Treat the event itself as the final word and update your records from the IDs that it carries.

Here `event` comes from `client.beta.webhooks.unwrap()`, while `mark_gone` and `save` are your own functions:

```python
data = event.data
if data.type.endswith(".deleted"):
    mark_gone(data)  # nothing left to fetch
elif data.type.startswith("session."):
    save(client.beta.sessions.retrieve(data.session_id))
```